Log lines from a concert-ticketing assistant show the status code and an identifier twice. Someone wrote a Go helper that appends both to the error message, assuming the message had neither.

The helper is redundant. With the Anthropic Go SDK, when the Claude API returns an error status, the text of `err.Error()` already includes the status code and any request ID. Logging that text once is enough.

If the team wants the ID as its own searchable log field, `*anthropic.Error` exposes it as `RequestID`, a value taken from the response headers:

```go
log.Println(err.Error())

var apierr *anthropic.Error
if errors.As(err, &apierr) {
	log.Println("request_id:", apierr.RequestID)
}
```

Here `err` is a non-nil error from a call such as `client.Messages.New()`. The ID is worth keeping, since it is useful when troubleshooting a failure with Anthropic support.